**Q: My Anthropic credentials are sorted. Is it true the knowledge-wiki quickstart still wants another environment variable with my name and email in it?**

It is. Whichever way you authenticate to Anthropic, the knowledge-wiki quickstart in anthropics/claude-quickstarts requires `EDGAR_USER_AGENT`, set to your name and email address:

```bash
export EDGAR_USER_AGENT="your-name your-email"  # SEC policy
```

The quickstart's skill.md gives SEC policy as the reason for the requirement. Leaving the variable unset does not stop the scripts from sending requests. They send a placeholder contact instead, and the SEC may throttle or refuse requests that carry it. Setting the variable comes in the authentication and environment step of the setup, before you pick a corpus tier and fetch the filings.